Anthropic's cowork-plugin-customizer skill (knowledge-work-plugins repository) covers the case where a user cannot supply a value during plugin customization. If the user doesn't know the answer or skips the question, Claude is told to leave the existing value unchanged. In generic plugin setup, where the template holds placeholders that begin with `~~` and await real values, the placeholder itself stays in place.